**Finding the agent, environment and vaults behind a deployment**

To learn which agent and agent version a deployment uses, which environment it is bound to and which vaults it refers to, a developer on the Claude Managed Agents beta calls `GET /v1/deployments/{deployment_id}`. In the example response, an ID like `vlt_011CZkZDLs7fYzm1hXNPeRjv` sits in the `vault_ids` array, and one like `env_011CZkZ9X2dpNyB7HsEFoRfW` is the `environment_id`. The agent reference is nested in the object named `agent`:

```json
"agent": {
  "id": "agent_011CZkYpogX7uDKUyvBTophP",
  "type": "agent",
  "version": 1
}
```